An executor model on the Claude API can request both a client tool, which your application runs, and the beta advisor tool within one turn. In that case the consultation with the advisor model waits until you reply: sending your `tool_result` blocks as usual starts the next request, and the advisor call executes at its beginning. Such a response is recognizable by its ending, which is `stop_reason: "tool_use"` rather than `"pause_turn"`.